The CTO of a small genealogy app has the admin role and wants to set up federation rules for her Claude organization from her laptop. Those Admin API endpoints accept only an access token with the `org:admin` scope, and she has never had one.

The latest version of the `ant` CLI can issue it interactively:

```bash
unset ANTHROPIC_API_KEY

ant auth login --profile admin --admin
export ANTHROPIC_AUTH_TOKEN=$(ant auth print-credentials \
  --profile admin --access-token)
```

Unsetting the key comes first, because the SDK and CLI prefer it over the token. `--profile admin` puts the sign-in under a separate profile, and `--admin` adds `org:admin` to the scopes a sign-in already requests.

She should use a shell kept for administration: the commands change environment variables, and this sign-in can make changes across the organization, whereas a usual one works in one workspace. It also makes `admin` the CLI's active profile in her other shells.